**Troubleshooting: setup checks for the Claude Cookbook multi-document agents notebook**

The Claude Cookbook recipe "Multi-document agents" (published March 2, 2024) is a Python notebook that combines LlamaIndex with Claude Opus 5.5. If your copy stops before the agents are built or queried, compare it with the recipe's setup cells.

**An import from `llama_index.llms.anthropic` or `llama_index.embeddings.huggingface` cannot be found.** The recipe installs three packages, not just the first one. Confirm that all of them are present.

```python
%pip install llama-index
%pip install llama-index-llms-anthropic
%pip install llama-index-embeddings-huggingface
```

**Async queries conflict with Jupyter's event loop.** A Jupyter notebook already has an event loop running in the background. Starting another for async queries produces nested event loops, and nesting is normally disallowed. The `nest_asyncio` module permits it. Outside Jupyter these two lines are unnecessary.

```python
import nest_asyncio
nest_asyncio.apply()
```

**Claude has no API key.** The recipe provides the key through an environment variable named `ANTHROPIC_API_KEY`. Check the spelling, and replace the placeholder with your own key.

```python
import os
os.environ["ANTHROPIC_API_KEY"] = "YOUR Claude API KEY"
```

**No embedding model is defined.** An embedding model turns text into vectors for the vector indexes. Claude is the LLM in this recipe, while embeddings come from a Hugging Face model, `BAAI/bge-base-en-v1.5`, which has to be created separately.

```python
from llama_index.embeddings.huggingface import HuggingFaceEmbedding

embed_model = HuggingFaceEmbedding(model_name="BAAI/bge-base-en-v1.5")
```